**Choosing a retrieval approach for each feature that uses Claude**

No app knows ahead of time what an individual customer will ask, so the way documents get retrieved for Claude is usually decided feature by feature, based on the questions each one receives. A store's returns-page help box gets questions that a single search satisfies, and speed favors the one-request approach: the app searches first, then calls the Claude API. The same store's support chat gets questions that one search can't fully cover. Complete answers there come from giving Claude a search tool.